Amazon Bedrock, Claude Models on Google Cloud (Google managed), Microsoft Foundry, and your own model gateway can all receive model calls from a self-hosted Claude Managed Agents server in place of the default Claude API. The destination determines what the server authenticates with: for example, your cloud provider's credential, a token that your gateway accepts, or a Claude API key. Whichever of these the server uses for its model calls is known as the inference credential.